After fixing an algorithm error and seeing the signature verify, a developer working with the Sign in with Claude beta has one more task for each ID token. It applies whichever approach got the signature to pass: setting the library to ES256, switching the app to RS256, or verifying the signature by hand. The order is signature first, and then a check of the ID token's claims.